An organization administrator inherited a folder of scripts that manage MCP tunnels through paths starting with `/v1/organizations/tunnels`. A colleague's newer code uses shorter paths, and the administrator wonders which set is current and whether the old scripts have already stopped working.

The older paths are Admin API endpoints. The Claude Tunnels API, with endpoints such as `POST /v1/tunnels/{tunnel_id}/archive`, supersedes them. The endpoints at `/v1/organizations/tunnels` remain available during a migration window, so the inherited scripts have not lost their endpoints yet, but the Tunnels API is the one to move to.

When the administrator ports each script, every request gains the header `anthropic-beta: mcp-tunnels-2026-06-22`, which the Tunnels API requires. The migration plan also records that the Tunnels API is in research preview and may change without a deprecation period.